For a quick trial, Tomasz started a telemetry receiver on a test server without a certificate and gave its plain `http://` address to the Claude add-in for Word. Nothing arrived. A teammate claims that a similar setup worked on her laptop with `localhost`.

Both results are expected with the custom OpenTelemetry collector for Claude for M365 (the Claude add-ins for Excel, PowerPoint, Word, and Outlook), which Claude Enterprise organizations and direct-provider deployments on Amazon Bedrock, Google Cloud Vertex AI, Microsoft Foundry, or an LLM gateway can configure. The add-in exports telemetry from each user's browser, and browsers block its requests to most `http://` addresses. The user's own machine, such as `localhost`, is a partial exception: some browsers allow it and others do not.

Tomasz should set `otlp_endpoint`, the collector's address setting, to a base URL that starts with `https://`.